Giving each team the data it needs while keeping appropriate controls in place calls for protections that someone has to build and maintain. At Carvana, the online car retailer, that job would previously have fallen to the company itself, said SVP of Engineering and Analytics Alex Devkar. In Anthropic's case study he credited the flexibility to grant that access under proper controls to Claude Tag, the AI agent Carvana deployed in Slack.